**Worked example: a Claude Code hook whose decision vanishes**

Priya has written a hook, a shell command that Claude Code runs automatically at a lifecycle event. It is not an async hook. It prints valid JSON and exits 0, yet its decision never takes effect, and the transcript contains no error. That combination gives her two causes to check: extra text on stdout ahead of the JSON, most often from an unconditional `echo` in the shell profile, or a JSON field placed at the wrong level. Each leaves its own trace in the debug log.

She restarts with logging enabled and triggers the hook:

```bash
claude --debug
```

**First search.** She looks in the debug log for `Hook output does not start with {` and gets a match. Her hook's stdout looked like this:

```text
Shell ready on arm64
{"decision": "block", "reason": "Not allowed"}
```

The greeting from her profile came first. For any hook that is not async, Claude Code treats output that does not open with `{` as plain text, so the JSON on the second line was ignored. The exit code of 0 explains why no error appeared.

**Second search.** Priya also checks the other cause by searching the same log for `Hook JSON output had unrecognized keys`. That entry tells her which misplaced fields Claude Code ignored, such as a `permissionDecision` left outside `hookSpecificOutput`. Once her profile no longer prints to the hook's shell, she triggers the hook again and repeats both searches.